A multi-tier hierarchy, in which helpers pass pieces of their task down to further helpers, isn't how direct delegation works in the Claude Managed Agents beta. There is a single level below the session's agent. That agent hands out each task, reads what every helper reports, and then picks the next step itself. These helpers are called subagents, and the approach is subagent delegation.